Starting her turn in the rotation, a junior DevOps engineer has no idea what her predecessor dealt with last week or what remains unfinished. Anthropic's CI on-call setup, built on Claude Tag and described by Sachin Malhotra on August 18, 2026, keeps separate records for separate readers. The file lessons.md is a journal that Claude keeps for itself, logging resolved incidents to guide its later investigations. For humans, the team produces handoff reports every Monday. Claude writes daily and weekly summaries so that one member of the team can pick up where another left off. Routines like this are scheduled in the on-call Slack channel with natural language prompts, such as "run CI handoff every Monday at 9:00am EST."